# Exercise: an access token turns up in a tool result

**Scenario.** An operator of self-hosted Claude Managed Agents, where the company runs the server, database, and sandboxes, opens a session about inventory lookups. One tool result from an MCP server contains an access token. The agent uses a `wag` vault credential, which relies on workload authorization grants.

**How did the token get there?** The MCP server wrote it into its answer. The Managed Agents server does not always remove such tokens, and one that remains becomes part of the session history.

**Where has it traveled?** It goes wherever session history goes: to the inference provider that answers model calls, to workers (the programs that run the agent's shell and file tools), into the database and its backups, and to anyone able to read the session.

**Does deleting the session settle it?** A delete through the API removes the session and its history from the database. Backups and other copies are untouched, and the server can refuse the delete while the session is running.

**Can the grant show which employee was involved?** It cannot, because a workload authorization grant identifies the agent. It carries the agent's ID, a tenant ID, and a workspace ID, plus any scope and authorization server tenant (`aud_tenant`) set on the `wag` credential. The tenant and workspace IDs offer no clue either, since both are always `default` in the documented grant setup.

**Can Anthropic log in and investigate?** No. Anthropic has no remote access to the server or to its log, and it neither issues nor holds a credential that the server would accept. The operator examines the server and its log.